# The parametric check's recorded fields, compared

Before the design-space-explore skill in Anthropic's Claude for Manufacturing plugin generates design variants, it runs a parametric check on the CAD model and records what it found. A *driving* parameter is one whose change regenerates dependent geometry.

| Field | Applies to | Meaning |
|---|---|---|
| `driving_parameters` | Each named parameter | Confirmed to drive geometry |
| `requested_not_driving` | Each named parameter | Asked for by the engineer, not actually driving |
| `external_references_present` | The whole model, checked once | Whether the model references geometry in another document |
| `parametric_check.ran` | The check itself | Always `true` once the step executes |

The first two fields are alternatives. Every parameter the engineer named is recorded on the `parametric_check` block as one or the other.

`requested_not_driving` explains a gap in the results. A non-driving parameter does not end the run, and variants are still generated for the parameters that work. Because the manifest names the parameters that could not be honored, `trade-study-report` is able to state that part of the requested design space was not explored. Without the entry, the report would simply have fewer rows and give no reason.

`parametric_check.ran` records something different, namely that verification took place at all. It is set to `true` even if every parameter checks out clean. The skill's reasoning is that "A model that passed the check and one that was never checked look identical unless the check itself is on the record." The rule comes from the plugin's shared file `absent-is-not-zero.md`: an absent verification is not the same fact as a confirmed one, and the manifest needs to be able to tell the two apart.